A customer support analyst suspects that the logs from her company's help bot hold more than routine complaints, and she asks whether anyone has found something useful in such records. Wondr Health did. Before the digital health company built Wonda, its Claude-powered AI coach, it already ran a Zendesk bot for its weight management program. That bot surfaced something unexpected: participants were anonymously asking questions that they wouldn't ask a human. Anthropic's case study says this highlighted an opportunity, and Wondr went on to build Wonda with the engineering firm Blank Metal. The pattern appeared again during testing, when evaluators told Wonda things they wouldn't tell a human coach.